**My manager asked why Voyage AI embeddings are supposed to be good, and I had no answer. Is it simply more training data?**

Data is one piece of it. An embedding model has something in common with a generative model: both use powerful neural networks to capture semantic context and compress it. An embedding model's output is a numerical vector that lets you measure how similar two texts are in meaning.

The quality of Voyage AI's embeddings is credited to its experienced AI researchers optimizing every component of the embedding process, including the model architecture, data collection, loss functions and the choice of optimizer.

If this is for a vendor decision on a Claude project, Anthropic's advice is still to assess several embeddings providers and find the best fit for your use case.